**Decision Guide: Does a Zoom Integration Need the High-Volume Meeting Pattern?**

The "High-Volume Meeting Platform" use case belongs to the Zoom plugin, a partner-built plugin for Claude kept in the knowledge-work-plugins repository that Anthropic publishes on GitHub. It is meant for a distributed system that creates Zoom meetings in large numbers and has to hold accurate meeting state despite retries, late webhooks and partial outages.

**When the plugin recommends it**

- Multiple workers or services create meetings concurrently.
- Durable event processing is needed.
- Missed webhook events are unacceptable.
- A degraded-but-safe mode is needed during Zoom or network instability.

**What adopting it involves**

If the system needs backpressure control, meaning a way to slow work down to a rate the downstream service can take, the pattern's rule is to queue everything that touches Zoom. On the event side, webhook signatures are verified before the durable write. During a downstream Zoom outage, a circuit breaker (a component that stops calls to a failing service) opens, and commands to create meetings remain in the queue.

**Where to read next in the plugin**

The use case lists the material it depends on:

- `rest-api/SKILL.md` is the primary skill.
- `webhooks/SKILL.md` covers events.
- `oauth/SKILL.md` covers auth and the token broker.
- `distributed-meeting-fallback-architecture.md` is the reference file for deep implementation detail.